While setting up a fitness-coaching app, a developer sees the same lookup behave in two ways: typed directly, it opens a browsable screen, and piped into another program, it prints JSON. This is how the `ant` CLI for the Claude API picks defaults. List and retrieve commands open the interactive explorer, a terminal interface for browsing responses, when they write to a terminal. When piped, they print indented JSON. Commands that create or modify resources default to `auto`, which prints indented JSON.

Passing `--format` overrides either default:

```bash
ant models retrieve --model-id claude-opus-5-6 --format yaml
```

```yaml
type: model
id: claude-opus-5-6
...
```

With the flag set, the developer gets YAML text in the terminal and the explorer doesn't open.